**Q: My Claude API responses are hit or miss. What's the quickest thing I can change in my prompts?**

Make them more specific. Being specific about what you want is one of the most effective ways to get better results from Claude. Anything a prompt leaves open is left to the model's interpretation, and that interpretation may not match what you had in mind. Add clear guidelines that describe the output you want, or steps that Claude should follow to get there. Either one gives Claude a clearer target to aim for. The Claude Academy course Building with the Claude API teaches this technique because it improves two things at once: the consistency of the output and its quality.